After changing email settings for self-hosted Claude Managed Agents on Docker Compose, the goal is a restarted `cma-server` service that `docker compose ps cma-server` lists as `healthy`. Any other status calls for `docker compose logs migrate cma-server`. Prepare the terminal first: proxy variables and variables beginning with `ANTHROPIC_`, `CMA_` or `SSL_CERT_` must not be set, and the `-f` options or `COMPOSE_FILE` value must match those that started the stack. The restart command is:

```bash
docker compose up -d --force-recreate cma-server
```